On a florist's web shop, a button should suggest a short greeting for the gift card. The PHP developer has the client ready and is unsure how the request itself is spelled, in particular the setting that caps the length of the reply.

A basic request in the Anthropic PHP SDK (`anthropic-ai/sdk`) is a call to `$client->messages->create()` with named arguments. The token cap is written in camelCase as `maxTokens`. Each entry in `messages` is an array with `role` and `content` keys:

```php
use Anthropic\Client;

$client = new Client();

$message = $client->messages->create(
    model: 'claude-opus-5-6',
    maxTokens: 16000,
    messages: [
        ['role' => 'user', 'content' => 'Write a two-line birthday greeting for a bouquet.'],
    ],
);
```

Here `'claude-opus-5-6'` selects Claude Opus 5.6. The reply arrives in `$message->content` as an array of blocks, and the greeting is read from the blocks whose `type` is `'text'`.